The Pennylane connector for Claude is read-only, and its listing spells out what that excludes. It can't create data in Pennylane, it can't modify data, and it can't delete data. It also can't move money. What remains is reading: Claude can look at records in the Pennylane accounting platform that the signed-in user already has permission to see and answer questions about them.